Suppose you need to add system-level context to a session in Claude Managed Agents, which is in beta. The event to send is `system.message`. If the goal is instead to get the agent working, or to change its course along the way, the right choice is an event from the `user` domain, written collectively as `user.*`. Both kinds travel from your application to the agent.